An IT administrator at a logistics firm gets a ticket: staff on desktop Excel and Outlook want to speak their requests to Claude, but the option isn't offered to them. The firm connects Claude for M365 through Amazon Bedrock, and that explains the ticket. Dictation, the feature that transcribes speech into a prompt, is available only to organizations that use direct Claude authentication. It is unsupported whenever Claude for M365 connects through a third-party platform, such as Amazon Bedrock, Google Cloud Vertex AI, Microsoft Foundry, or an LLM gateway. Running the desktop application is a separate requirement, and meeting it does not lift this one. The administrator can close the ticket by pointing staff to their operating system's built-in dictation or to the dictation feature in their Office application.